At a construction firm, the backup administrator signs in to the backup console with the same company account he uses for email. Nightly jobs succeed, but nobody has restored everything end to end.

Mandiant found ransomware operators actively targeting backup infrastructure, identity services, and virtualization management planes. Anthropic Cybersecurity Lead Michael Moore cites that finding in his December 2026 article "Seven security projects for defenders to start now" as evidence that attackers understand how much recovery matters.

His recommendation has three parts. Keep immutable backups in a separate administrative domain. Use credentials for them that don't depend on the production directory. Test full restores on a schedule. For this administrator, that means moving immutable copies into their own administrative domain, replacing his everyday sign-in with credentials independent of the production directory, and putting full restore tests on the calendar.